Calling Claude in one workspace, or in several, is the job of a Developer API key in a Claude Console organization. Managing the organization as a whole is a separate job with a separate credential, which a member cannot create unless that member is an admin. The credential for whole-organization management is the Console Admin API key.